`client.messages.create` accepts a Files API reference alongside a text prompt, with no beta header, in the Anthropic Python SDK (0.124.0 or later). This request asks `claude-opus-5-6` to summarize an uploaded report, then prints each text block found in `response.content`:

```python
import anthropic
from pathlib import Path

client = anthropic.Anthropic()
uploaded = client.files.upload(file=Path("report.pdf"))

response = client.messages.create(
    model="claude-opus-5-6",
    max_tokens=16000,
    messages=[{"role": "user", "content": [
        {"type": "text", "text": "Summarize the key findings in this report."},
        {"type": "document", "source": {"type": "file", "file_id": uploaded.id}},
    ]}],
)
for block in response.content:
    if block.type == "text":
        print(block.text)
```

The report's content is billed as input tokens.